If a request to archive an MCP tunnel certificate through the Claude Admin API fails with HTTP status 403, the field to inspect in the response body is `error.details.error_code`. For the beta Archive Tunnel Certificate endpoint, which is deprecated and superseded by the Claude API's `/v1/tunnels`, the specific code paired with a 403 is `sandbox_egress_restricted`. Error handling should not stop at that one code, because the general HTTP errors that apply to every method are possible here too.